**`anthropic-version` header on Get RBAC Role**

`anthropic-version` is an optional string header accepted by Get RBAC Role, the beta Claude API endpoint that retrieves one RBAC (role-based access control) Role by ID through `GET /v1/organizations/rbac_roles/{rbac_role_id}`. Anthropic's example request for this endpoint sets the header as follows:

```
anthropic-version: 2026-10-21
```

Get RBAC Role is part of the RBAC Roles API, so the call is available to Claude Enterprise organizations only.